Dev, a contractor building an onboarding assistant for a hotel chain, wants one function that takes a question, fetches plenty of candidate passages, trims them to the best few and hands back text ready for a prompt.

The Python function `retrieve_advanced` in the Claude Cookbook guide "Retrieval augmented generation" (July 2, 2024) has that shape. It searches a `SummaryIndexedVectorDB`, the guide's summary-indexed vector database class, and then calls `rerank_results`, which asks Claude to pick the most relevant documents.

```python
def retrieve_advanced(
    query: str, db: SummaryIndexedVectorDB, k: int = 3, initial_k: int = 20
) -> tuple[list[dict], str]:
    initial_results = db.search(query, k=initial_k)
    reranked_results = rerank_results(query, initial_results, k=k)
    new_context = ""
    for result in reranked_results:
        chunk = result["metadata"]
        new_context += (
            f"\n <document> \n {chunk['chunk_heading']}\n\n{chunk['text']} \n </document> \n"
        )
    return reranked_results, new_context
```

By default, `initial_k` gathers 20 candidates and `k` keeps 3; both are configurable. Dev receives two values: the reranked results and a new context string.